**Managed Agents advisor: options and output**

The advisor in Claude Managed Agents, configured as the `advisor` member of an agent's `multiagent` block, supplies advice from a chosen model to a session. It offers no `max_uses`, `max_tokens` or `caching` options. Its advice is delivered as thread events on the session's event stream. It does not come back in `advisor_tool_result` blocks, which are the response format of the Claude API's beta advisor tool.